A `needs-discovery` cell is one of the states that a civil element chart can carry in the `/claim-chart` skill of Anthropic's claude-for-legal `litigation-legal` plugin. According to that skill, such a cell often becomes a deposition topic for `litigation-legal:deposition-prep`. The flow then runs back the other way: once the deposition has happened, the new testimony fills cells in the chart.